**Doesn't `allow` on `"*"` mean everything is pre-approved? Claude still prompts before merging a PR.**

The `"*"` wildcard has exceptions. In the `toolPolicy` (per-tool approval settings) of the local GitHub connector in Claude Desktop on third-party inference, an `allow` for `"*"` leaves out seven irreversible tools: `merge_pull_request`, `push_files`, `create_or_update_file`, `delete_file`, `actions_run_trigger`, `pull_request_review_write`, and `delete_repository`. A user can still approve one of these for the rest of a task, unless the admin sets that tool to `ask`. Two version notes matter: from Claude Desktop 19.28495.1, an `allow` naming one of the seven exactly takes effect, and from 19.39161.1, tasks in Auto mode can call them without a prompt.